**My colleague's stream shows live previews of our Claude Managed Agents session and mine doesn't. Isn't that a session-wide setting?**

It is set per stream connection. In Claude Managed Agents (beta), those previews are event deltas, and the server emits them only on connections that opt in, whether the stream is session-level or per-thread. Your connection needs the `event_deltas` parameter as well. Its spelling varies by client:

- curl: `event_deltas[]`
- CLI: `--event-delta`
- Java and PHP: `eventDeltas`
- C# and Go: `EventDeltas`

You can't recover the previews you missed by listing events afterward. Deltas exist only on the stream, and the server never persists them to the session's event history.